`used_usd`, `limit_usd`, and `period` are optional from a Claude Code status line script's point of view, even when `rate_limits.spend_limit` (the Claude apps gateway's spend limit object) is present. The script receives the percentage before these three, so each needs a fallback. Before Claude Code v2.1.295, setting `CLAUDE_CODE_DISABLE_NONESSENTIAL_TRAFFIC` kept them absent, because it turned off the request that fetches them.

```bash
jq -r '.rate_limits.spend_limit.used_usd // empty'
```